"I'm converted" is what some initially skeptical Thomson Reuters employees said after a couple of hours, according to CTO Joel Hron. He told the story when Anthropic asked what had surprised him most, and his answer centered on ordinary enterprise files: spreadsheets and presentations in particular were analyzed, transformed and generated well. The tool that impressed them was Cowork, Anthropic's agentic product that the company was piloting.